When Claude needs a database query run or a file written, it does not perform the action itself. Its output is a structured request, and something else executes it: either code that the developer wrote or Anthropic's servers. Whatever the operation produces is then returned to the conversation. This sequence of request, outside execution and returned result is how tool use operates on the Claude API.